**I thought the session stream showed everything. Why can't I see all the tool calls my subagents make?**

In a Claude Managed Agents multiagent session (beta), where a coordinator agent delegates to subagents, each agent runs in its own thread, a context-isolated event stream. The session-level stream is the primary thread. It carries the coordinator's trace plus a condensed view of subagent activity: thread status transitions and cross-thread messages. It does not carry every subagent tool call.

To inspect one subagent in detail, use the per-thread endpoints with that thread's ID:

```
GET /v1/sessions/{sid}/threads/{tid}/events
GET /v1/sessions/{sid}/threads/{tid}/stream
```

The first lists the thread's events and the second streams them.